Which streaming call should a Python developer reach for first on the Claude API? The recommended one tracks the state of the response as it comes in, so the developer doesn't have to assemble the result by hand. That call is `messages.stream()` in the Anthropic Python SDK. Incremental text comes from its `text_stream` attribute, and the accumulated message comes from its `get_final_message()` method. A script that only wants the assembled result can call the method directly:

```python
with client.messages.stream(
    model="claude-opus-5-6",
    max_tokens=64000,
    messages=[{"role": "user", "content": "Draft a product announcement"}]
) as stream:
    message = stream.get_final_message()
```